`recommendation_provisional` is a required boolean on the intake form contract in the claude-for-manufacturing plugin. It is true while any question to the customer is still open. The bid recommendation exists anyway, because under the contract it never waits. While the flag is true, `would_change_recommendation` becomes required. Each of its entries names the open question, the line it affects (or `all`), and what that line's recommendation becomes under which answer.